**`NODE=none` in `egress-check.sh`**

`NODE=none` is the setting for a self-hosted Claude Code runner that runs directly on a VM. It makes the egress check script for the self-hosted Agent Proxy (public beta) inspect kernel settings in place of node addresses. The `smc` and `rxrpc` modules must be off, meaning the last line of `modprobe -n -v` output starts with `install /bin/false`. Multipath TCP must be off, with `/proc/sys/net/mptcp/enabled` absent or set to 0. And `/etc/request-key.d/dns_resolver.conf` must contain this exact line:

```text
create dns_resolver * * /bin/false
```